**Q: I've finished a task in the employment-legal expansion tracker. I set its status to "closed", yes? And can I file it under a "legal" category?**

Neither value appears in the template. The international-expansion skill, in the employment-legal plugin of Anthropic's claude-for-legal repository, lists these options for each open item in its YAML tracker:

```yaml
category: [structure / tax / finance / hr / outside-counsel / compliance]
status: [open / in-progress / done / blocked]
```

A finished task is marked `done`. The other three statuses are `open`, `in-progress` and `blocked`. For `category`, choose one of the six listed: `structure`, `tax`, `finance`, `hr`, `outside-counsel` or `compliance`. As one example of status in use, the skill adds the outside-counsel briefing request to the tracker with owner Outside Counsel and status `open`.